Matter board, an artifact (interactive tool) in the Claude for Legal gallery, takes engagement letters, emails, or spreadsheets and turns them into one board of open matters. For each matter it shows the owner, the next step, and the next deadline. Regulatory horizon scan, also in the gallery, maps upcoming regulations on a timeline based on a company's business and where it operates. It ranks those regulations by impact and includes links to their sources.